**Checking whether a backdrop will be visible**

Not every Claude Code session shows a mod's backdrop: terminals don't draw them, while the Code tab in the Desktop app does. A mod finds out from the value its request resolves with. A connected app that reports backdrop support produces `isDrawn: true`; otherwise the mod gets `isDrawn` as `false` together with a `reason` saying why. Both fields come from `$.theme.set`, which requires Claude Code v2.1.319 or later.